**Why a `/usage` reply in the TypeScript Agent SDK may be text only**

An API-key session that sends the prompt `/usage` receives the report as text in `message.content` with no structured copy, and so does any version before Agent SDK v0.3.273. Structured data comes only when three conditions are all met: authentication uses a claude.ai credential, that credential shows a known plan type or has the `user:profile` scope, and the account is not on usage-based billing. Prefer the structured form when it exists and use the text otherwise. It has type `SDKUsageReport` and arrives in `usage_report`.

```typescript
for await (const message of query({ prompt: "/usage" })) {
  if (message.type === "assistant" && message.usage_report) {
    console.log(message.usage_report);
  }
}
```